**Q: With nothing but the built-in `sec-default` hooking a given event in Claude Code, does the engine still bother running it through the chain?**

For several events it does not. The events are `env.get`, `command.describe`, `tool.describe`, `tool.offer`, `agent.offer`, `agent.report`, `attribution.text`, `prompt.section` and any `vcs` event other than `vcs.diff`. Where the copy of `sec-default` built into Claude Code is the only plugin hooking one of them, a `$.env.get` call and the engine's own raises of the others run no chain. The plugin would only pass the event on, so the answer is the engine's own. `tool.judge` goes a step further: it is not raised at all where only that copy's hook could run.